**Our app handles PHI. Do we need both HIPAA readiness and ZDR on the Claude API, or are they basically the same thing?**

They differ, and you don't need both. HIPAA-ready API access is designed as an alternative to zero data retention (ZDR) for organizations that handle protected health information (PHI). ZDR keeps customer prompts and responses from being stored at rest once the Claude API response has been returned, except where needed to comply with law or combat misuse. HIPAA readiness permits retention, with safeguards that protect PHI. Their feature coverage differs too: context editing and async tools, for example, are ZDR eligible but not HIPAA eligible.